**Q: Hi, I'm new to all this. I'd like to read up on what Anthropic does with personal data, but I have no idea which documents to open. Where is it written down?**

There are three places to look. Anthropic explains how it handles personal data in its Privacy Policy, in its Data Processing Addendum, and in its Help Center articles.

Between them, these materials address personal data that Anthropic gets directly from consumers as well as personal data that it handles when acting as a processor for its customers. They are also what Anthropic refers people to when it is asked about its approach to GDPR or related issues, so the same three resources are the starting point for that question.